Offering or withdrawing an entire MCP toolset midway through a Claude Messages API conversation needs only a `server_name`, given in an `mcp_toolset_reference`. Targeting a single MCP connector tool needs both `server_name` and `name`, in an `mcp_tool_reference`. For a tool listed in the request's `tools` array, the shape is `{"type": "tool_reference", "name": "..."}`. Each of these goes in the `tool` field of a `tool_addition` or `tool_removal` block, except when the block defines a tool in the message. Mid-conversation tool changes are in beta.